Roughly one test run in ten fails for a developer building an invoice-matching tool: the start of the agent's output is missing. Her code sends the task first and then starts listening. She has tried retries, and the failures stay random.

This is a race condition. In Claude Managed Agents (beta), the session event stream gives real-time updates as the agent works, but it delivers only the events emitted after it opens. Whatever the session emits between the send and the opening of the stream never shows up on that stream. Reversing the order fixes it. With the Python SDK:

```python
with client.beta.sessions.events.stream(session.id) as stream:
    client.beta.sessions.events.send(
        session.id,
        events=[{
            "type": "user.message",
            "content": [{"type": "text", "text": "Match March invoices to orders"}],
        }],
    )
    for event in stream:
        print(event.type)
```

The stream is already open when the message goes out.